The settings panel of a market-research assistant has a switch for its chart-making tool. Whenever a user flips it, the code immediately appends a message that grants or revokes the tool for `claude-opus-5`, whatever the conversation's last entry happens to be. Some of those last entries are paused turns.

That unconditional append needs a guard. With mid-conversation tool changes in the Messages API, a `role: "system"` message holding `tool_addition` blocks (which offer a tool) or `tool_removal` blocks (which withdraw one) is not allowed directly after a paused turn. It must also satisfy the usual placement rules that govern every mid-conversation system message.

The app should record the user's choice, check what ends `messages`, and add the change only at a permitted position. It takes effect from there onward. Tool changes are in beta and require `inline-tools-2026-09-15` or `mid-conversation-tool-changes-2026-07-01` as a header.